Bringing four things from Salesforce directly into Claude, namely its data, workflows, business logic, and governance, was the substance of an August 2026 expansion of the partnership between Anthropic and Salesforce. The expansion is called Claudeforce, and Anthropic describes it in the case study "Re-engineering how a global enterprise builds itself."